`settingSources` is the `query()` option in the TypeScript Agent SDK that selects which settings files load from disk. When it is omitted or `undefined`, `query()` loads the same filesystem settings as the Claude Code CLI: user, project and local. The option does not govern everything, since some inputs are read regardless of its value.

```typescript
import { query } from "@anthropic-ai/claude-agent-sdk";

// No settingSources: user, project and local settings load
const result = query({ prompt: "Analyze this code", options: {} });
```